Firmware for a smart thermostat line ships through an agent on the Claude API. A hardware test suite runs as an async tool, meaning its result can appear much later in the conversation than its call. The team assumed Claude would hold off on the rollout until the tests reported back, yet one morning the rollout call came while the suite was still running.

Claude keeps working while an async call runs, so it can call a risky tool before the approval or check has passed. The fix belongs in the application's own code, which is the main safeguard for a deploy, refund, or payment that needs something cleared first. The function behind the rollout tool should refuse until the team's own records show a passing run. Claude's reading of a tool result shouldn't be what holds the step back.